# Troubleshooting: Claude Office add-in can't reach Foundry after setting `azure_base_url`

**Situation.** The Claude add-in for Excel, PowerPoint, Word or Outlook uses Foundry direct, and an admin has set `azure_base_url` so that Microsoft Foundry requests pass through the organization's own gateway. Requests are not getting through.

**Check the URL and the network.** The add-in calls the gateway from the browser. The gateway URL must use HTTPS, and your network must allow the gateway's domain.

**Check the route.** The add-in appends `/v1/messages` to the base URL. With `azure_base_url` set to `https://ai-gateway.example.com/foundry/anthropic`, the gateway receives requests at:

```
https://ai-gateway.example.com/foundry/anthropic/v1/messages
```

This replaces `https://<resource>.services.ai.azure.com/anthropic/v1/messages`.

**Check the credential the gateway expects.** It is whatever the Foundry resource itself would have received. Key-based deployments send the API key in `x-api-key`. Deployments with keyless sign-in send each user's Microsoft Entra ID token as `Authorization: Bearer`.

**Check CORS.** The add-in's taskpane loads from `https://pivot.claude.ai`, so every gateway call is cross-origin, and the browser silently drops responses that lack CORS headers. Return `Access-Control-Allow-Origin: https://pivot.claude.ai` (or `*`) on all responses, errors included, and not only on the OPTIONS preflight.

**Check the preflight's header list.** On this path the add-in also sends `anthropic-beta`, plus `authorization` when keyless sign-in is in use, so the preflight must allow both. Name `authorization` explicitly in `Access-Control-Allow-Headers`, because a `*` wildcard does not cover it.

**Check forwarding.** Allowing `anthropic-beta` in the preflight is only half of the requirement. The gateway must also pass that header on to Foundry.